It is late, and Andrei is watching a long migration run in a Claude Code session that he earlier sent to the background and then reattached to. He wants his terminal back but worries that leaving will kill the job, so the window has stayed open all evening.

What `/exit` does in Claude Code depends on where it is typed. Ordinarily it exits the CLI. In an attached background session, it detaches instead, and the session keeps running.

```
/exit
```

A background session is one that runs detached from the terminal; `/background` creates one from the current session. Since Andrei is attached to such a session, `/exit` releases him while the migration continues. The alias `/quit` is interchangeable with `/exit`.